**The `aws_account` field in a federation rule condition**

`aws_account` is a field inside the `https://sts.amazonaws.com/` claim of an AWS identity token. A Claude API Workload Identity Federation rule can match it with a CEL `condition` to pin the AWS account ID. Doing so gives the rule a second check beyond `subject_prefix`, guarding against a prefix that was configured incorrectly.